**Q: My Debian-based sandbox image for self-hosted Claude Managed Agents fails to build at `RUN test -r /etc/terminfo/d/dumb`. Isn't that path the same everywhere?**

It varies by base image. That line halts the build when `d/dumb`, the terminal description that the worker's `bash` reads, is missing from the named directory. `/etc/terminfo` is right for Alpine with `bash` installed. On another base, such as Debian or Ubuntu, use `/lib/terminfo` or `/usr/share/terminfo`, whichever contains `d/dumb`.

Put that directory in both the `TERMINFO` setting and the test. If the file is under `/lib/terminfo`, for example:

```dockerfile
ENV INPUTRC=/etc/inputrc TERMINFO=/lib/terminfo HISTFILE=/dev/null
RUN test -r /lib/terminfo/d/dumb
```

Both lines belong before any `USER` line in the Dockerfile.